**Q: How quickly do people have to confirm they got a hold notice from the claude-for-legal legal-hold skill, and when does the hold end for them?**

Under the default template in the litigation-legal plugin's legal-hold skill, custodians (the people who receive the notice) are asked to acknowledge receipt within three business days. The template leaves a placeholder for the method: reply, link or form.

The notice sets no expiry date. It says, "This notice remains in effect until you receive written notice of its release." Until that written release arrives, the custodian remains under the hold. The template also warns recipients that they may be asked to reaffirm compliance at periodic intervals.